Haloo Trademark Clearance, a listing in the Claude marketplace that connects Claude to Haloo, supports three kinds of request. Users can ask Claude to run a clearance search for a new brand name. They can ask it to suggest alternative name options if conflicts are found. They can also ask it to draft a trademark application with the best filing strategy given the results.